**Q: How far back does the claude-for-legal wage-hour-qa skill look on an FLSA back-pay claim?**

The skill, part of Anthropic's employment-legal plugin, gives the Fair Labor Standards Act statute of limitations as 2 years, or 3 years for willful violations, citing 29 U.S.C. §255(a). It tells Claude to state the lookback period explicitly and to compute both bookends, meaning a 2-year figure and a 3-year figure. The exception is when the user has already established the willfulness posture, that is, whether the violation is being treated as willful. These periods are federal; the skill separately notes that many states have longer lookback periods.